Months ago, a developer exported a secret key in his shell startup file for a side project and forgot about it. Now he is building an autonomous tide-table summarizer for a sailing club with Claude Managed Agents (beta). He ran `ant auth login`, picked the club's workspace, and finds that his sign-in is apparently being ignored.

The leftover variable explains it. After a sign-in, the Claude SDK and the `ant` CLI use those credentials automatically only when `ANTHROPIC_API_KEY` is not set. While the variable has a value, neither tool picks up the sign-in on its own.

Clearing the variable in the current shell lets both use the signed-in credentials:

```bash
unset ANTHROPIC_API_KEY
```

He also removes the export line from the startup file so that new shells start without it.